Two conditions have to line up for Claude inference on Microsoft Foundry to stay inside the United States. First, the deployment uses the Hosted on Azure option, since deployments hosted on Anthropic offer only Global Standard. Second, in the deployment settings you pick the US-limited scope instead of **Global**. The field is **Region scope**, the value is **Data Zone**, and the result is a US Data Zone Standard deployment.